To be notified when AI-powered meeting Q&A changes state or delivers an answer, an app built on the Zoom Meeting SDK for Windows needs an event handler attached to the query helper. The Zoom plugin's AI Companion example (in the anthropics/knowledge-work-plugins repository) obtains the `IMeetingAICompanionQueryHelper` from the AI Companion controller, creates a handler object, and passes its address to `SetEvent`. That handler's class derives from `IMeetingAICompanionQueryHelperEvent`.

```cpp
IMeetingAICompanionQueryHelper* queryHelper = 
    aiCtrl->GetMeetingAICompanionQueryHelper();
if (!queryHelper) return;

AIQueryEventHandler queryHandler;  // derives from IMeetingAICompanionQueryHelperEvent
queryHelper->SetEvent(&queryHandler);
```